A hackathon organizer tracks each team's connection to its MCP server in a spreadsheet that is always out of date. She would like code to open the connections on Friday, show which exist, and retire them on Sunday.

For MCP tunnels on Claude Platform (research preview), the Tunnels REST API at `/v1/tunnels` handles this. It supports:

- creating, listing and archiving tunnels
- registering CA certificates
- revealing or rotating the tunnel token

Friday's job creates tunnels, a list call replaces the spreadsheet, and Sunday's job archives them.

Authentication needs planning first. Every endpoint requires an access token obtained through Workload Identity Federation (WIF) that carries the `workspace:manage_tunnels` scope, sent as `Authorization: Bearer <token>`. Admin API keys are not accepted on any of these endpoints, read operations such as listing included.